To find the last day anyone in an RBAC (role-based access control) group used Claude during a date range, a Claude Enterprise organization can add `group_by[]=rbac_group_id` to a Claude API call to `GET /v1/organizations/analytics/users`, the List User Activity endpoint, using a key with the `read:analytics` scope. One active member is enough to set the group's latest day. If the request covers a single day, the value is simply the `date` that was asked for. Provided last-activity reporting is enabled, each grouped row reports it under `last_activity_date`.